At a newsroom fact-gathering service, the helper agent returns long reports that wander off topic and cite nothing. The lead agent that assembles each story brief has no way to trace the claims.

Claude Managed Agents (beta) lets each agent in a multiagent session run on its own `system` prompt, so the research worker can get a narrow one. Only a subagent's report returns to the coordinator, the agent that delegates, so the prompt should shape that report. In Python, the developer passes this to `client.beta.agents.create`:

```python
system="Answer exactly the question you are given. Search and read as much as you need, then report concise findings with a source URL or file path for every claim."
```

The prompt confines the worker to its assigned question and leaves the amount of reading open. It also requires short findings with a URL or file path behind each claim.